**`requires_action`: a durable human wait in Claude Managed Agents**

`requires_action` is the native human-in-the-loop gate in Claude Managed Agents. Through it, a session sits idle on the server until the application responds, so the wait for a human is durable. The Claude Cookbook's MongoDB Atlas fraud-review example uses it for risky cases and drives the session with a simple streaming loop. That loop is meant for development only. In production, drive the session from a durable backend with the webhook pattern.